A software company with two business lines reported last night, and Mei needs to see where her forecasts missed. She wants each reported number beside the one she expected.

After an earnings release, the `model-update` skill in Anthropic's `anthropics/financial-services` repository has Claude plug reported actuals into this template, where delta is the difference between estimate and actual:

```
| Line Item | Prior Estimate | Actual | Delta | Notes |
|---|---|---|---|---|
| Revenue | | | | |
| Gross Margin | | | | |
| Operating Expenses | | | | |
| EBITDA | | | | |
| EPS | | | | |
| [Key metric 1] | | | | |
| [Key metric 2] | | | | |
```

EBITDA is earnings before interest, taxes, depreciation and amortization, and EPS is earnings per share. The last two rows are placeholders for key metrics. Where segment detail applies, as it does for Mei's company, Claude also updates each segment's revenue and margin and notes any segment mix shifts.